Gate sensors in a parking-garage network report to a Go service, and its maintainer wants Claude Opus 5.6 to phrase fault reports for attendants. His draft import stops at the repository name, and a reviewer flags the line as incomplete.

The module path of the Anthropic Go SDK carries a version suffix, `/v2`, and the suffix belongs in the install command and the import alike:

```bash
go get github.com/anthropics/anthropic-sdk-go/v2
```

Text goes into a text block, the block goes into a user message, and the message goes into `anthropic.MessageNewParams`. `client.Messages.New` returns the message and an error, so `err` is checked before `message.Content` is read.

```go
package main

import (
	"context"
	"fmt"
	"log"

	"github.com/anthropics/anthropic-sdk-go/v2"
)

func main() {
	client := anthropic.NewClient()
	report := anthropic.NewTextBlock("Explain to an attendant: gate 4 arm stuck open.")
	params := anthropic.MessageNewParams{
		Model:     anthropic.ModelClaudeOpus5_6,
		MaxTokens: 1024,
		Messages:  []anthropic.MessageParam{anthropic.NewUserMessage(report)},
	}
	message, err := client.Messages.New(context.TODO(), params)
	if err != nil {
		log.Fatal(err)
	}
	fmt.Println(message.Content)
}
```